**Wall-clock ceiling versus inactivity timer**

A hard wall-clock ceiling caps the total time one eval case may take, whether or not its Claude API stream still appears alive. An inactivity timer cannot replace it: a hung streaming connection can send keepalives indefinitely, so the timer never sees silence. Only the cap on total case time reclaims the worker slot. An attempt cut off by the ceiling is written as a timeout to `errors.jsonl`, the sidecar file for attempts with no scorable output, and is never scored as a zero.